Fanning out an uplift before its pilot has run is not allowed in the Code Modernization plugin, and the sign that no pilot took place is a missing `PLAYBOOK.md`. That playbook sits among the uplift stage's artifacts, next to `DELTA_CATALOG.md` and `BASELINE.md`. Per-unit results (does the unit build on target, and was the baseline reproduced?) are recorded in `modernized/$system-uplifted/UPLIFT_NOTES.md`, with `$system` naming the system. The `modernize-status` command checks all of these files in its inventory.